**Q: We manage our developers' laptops locally and are moving to an Enterprise Admin Console organization. Does signing in to Claude Code throw away the machine's managed settings?**

Several of them survive. Claude Code 2.1.337 (December 4, 2026) changed sign-in to an organization in Anthropic's Enterprise Admin Console so that it kept these settings from the computer:

- The managed allow rules and the default mode were kept.
- The status line and the MCP server list were kept unless the console has its own.

The condition about the console having its own applies to the second pair only. If your admins define a status line or an MCP server list in the console, the computer's version of that item is not kept.